**Parallel tool use in an async tool loop**

Parallel tool use is the Claude Messages API behavior in which Claude calls several tools in a single response. Some of those calls can go to async tools, meaning tools whose work runs in the background while the application first answers with a running result and sends the final result later. A loop written for async tools therefore can't assume that each response holds one tool call. A response may contain several, and only some of them may be async. Async tools work only on the models that support them.